**Model check outcomes: keep or drop**

For each replayed `thinking` block, the model check on the Claude API decides whether the model serving the request can read it. A block that fails is dropped from that call and the request continues, as of 2026-09-03. No setting turns that failure into an error. For instance, Claude Opus 5 cannot read Claude Fable 5.1 blocks, and with the beta header on, each omission is reported in this shape:

```
{"type": "thinking_dropped", "reason": "model_binding_mismatch", "path": ...}
```